Giving Claude Cowork to certain teams instead of the whole company is possible on Enterprise plans through groups and custom roles. The main Cowork switch cannot make that distinction, since **Enable for your organization**, which Team and Enterprise owners find in Organization settings > Cowork, applies across the entire organization.